A site reliability engineer, Amara, notices that her job for switching paused Claude API keys back on logs nothing more than "request failed" and a status number. Different problems end up looking identical in her alerts.

The Enable API Key endpoint (`POST /v1/organizations/api_keys/{api_key_id}/enable`, in the Claude API's beta organization API) reports a more specific reason in the response body. Its own error codes appear as the value of `error.details.error_code`. They are `org_api_key_limit_exceeded` and `workspace_api_key_limit_exceeded`, both with HTTP status 400, and `api_key_requester_unconfirmed` and `sandbox_egress_restricted`, both with HTTP status 403.

Because each status is shared by two codes, Amara should log `error.details.error_code` next to the HTTP status. Her job also needs a fallback branch, since this endpoint, like any Claude API method, can return the general HTTP errors as well.